**Q: Walk me through one query in the Rust client from the MCP "Build an MCP client" tutorial. Is it a single request to Claude and done?**

It can take several rounds. The client first sends your query and the Model Context Protocol (MCP) server's tool definitions to Claude, which chooses which tools to use, if any. The client executes every requested tool through the MCP session and validates structured results against the tools' output schemas. It then sends the results back, including failures marked with `is_error`, together with Claude's own content blocks, unchanged.

That cycle of choosing, executing and returning results repeats until Claude answers without a tool call or the query reaches `MAX_TOOL_TURNS`, the constant that caps the number of rounds. After that, the client displays the collected text in the terminal.